The `scored` field on a grader result in Claude Code's `claude plugin eval` is `false` when that grader is excluded from the run's score. A grader is a pass/fail check on what Claude produced. In a two-arm run, where each case runs both with the plugin and as a no-plugin baseline, such an exclusion is by design. That explains how a grader can show `passed: false` under a run that scored 1.0.